`examples/web-shared/protocol.ts` in `anthropics/commerce-agents` mirrors the event list in `commerce_common/streaming.py`, and a UI for a commerce agent renders that event stream. Next to it, `turn.ts` shows a `ui_partial` event being replaced by its final `ui` event. Cards correspond to the role's `PRESENTATION_COMPONENTS` in `enrichment.py`, with the payload model in `tools/presentation.py` serving as the card's props. `present_suggestions` renders as chips on the composer. A project without a frontend starts from the `examples/retail/` web apps over `examples/web-shared/`, installed from `examples/` with:

```bash
npm ci
```